**My cost spreadsheet charges cached input at 10% of the input price for every Claude model. Can I reuse that for Claude Mythos 5.1, and where should I check the rates?**

No, because the price of a prompt cache read differs by model. On Claude Mythos 5.1 a cache read costs 2.5% of the base input price: $0.25 per million tokens (MTok), against $10 / MTok for input. Claude Opus 5.6 and Claude Sonnet 5.6 charge 5%, while Claude Haiku 5.5 uses the 10% rate.

Check your numbers against the Claude Platform Pricing page at https://platform.claude.com/docs/en/about-claude/pricing. Anthropic publishes the full Claude price list there, including prompt caching rates and batch discounts. On Claude Mythos 5.1, the Batch API discount is 50% on input and output.